**Can I see how much each person on my team is allowed to spend, and how much they've used, from Terraform?**

Yes. The Anthropic Terraform provider (`anthropics/anthropic`) has a data source called `anthropic_beta_effective_spend_limits`. It returns a read-only `items` list whose rows give an organization member's effective spend limit for a period, along with what that member has spent so far in that period. All of its arguments are optional, so the smallest configuration is an empty block:

```hcl
data "anthropic_beta_effective_spend_limits" "all" {}
```

Keep in mind that the provider is public beta, pre-release software. Anthropic warns that there may be breaking changes that require updates to your configuration.